**`MONGO_URI` stays outside the Claude Managed Agents sandbox**

`MONGO_URI` is the MongoDB connection string used by the Claude Cookbook's MongoDB Atlas fraud-review agent. In that example, which uses host-side custom tools (Path A), neither `MONGO_URI` nor the embedding key ever enters the agent or its sandbox. The split that makes this possible is simple: the Claude Managed Agents loop runs on Anthropic's side, while the data path to MongoDB runs in the developer's own Python notebook process.